Checking the usage of a sports-highlights caption writer, an operations engineer realizes that a teammate's unrelated test script on Azure could obtain Claude access through the same rule. The rule checks only the application that the token is addressed to and the company tenant:

```json
"match": {
  "audience": "<APP_ID>",
  "claims": { "tid": "<TENANT_ID>" }
}
```

That federation rule is too broad. With Workload Identity Federation on Microsoft Entra ID, any identity in the tenant can request a token for the registered Claude API audience, so `audience` and `tid` together do not single out a workload. A rule with no match on `oid` (or on `azp`/`appid`) authorizes every managed identity and service principal in the tenant, and so does a rule with a wildcard or partial-GUID `subject_prefix`. Add the caption writer's full object ID:

```json
"claims": {
  "oid": "9f8e7d6c-1a2b-3c4d-5e6f-...",
  "tid": "<TENANT_ID>"
}
```